**Q: I've run diligence for years and don't trust a grid I can't trace. My understanding is that Claude for Legal's tabular review cites every cell. Correct?**

That's correct. `/corporate-legal:tabular-review`, in the corporate-legal plugin of Anthropic's Claude for Legal, gives one row per document with every cell cited, and it writes a multi-sheet `.xlsx` that includes a sources sheet. Two more commands support diligence. `/corporate-legal:diligence-issue-extraction` extracts issues from documents in the VDR (virtual data room) according to your house thresholds. `/corporate-legal:material-contract-schedule` builds the material contracts disclosure schedule. All three produce drafts for attorney review.